**My stream handler only matches `text_delta`, so I figured Claude's thinking would come through there too. Nothing shows up. Why?**

Thinking has event types of its own. When you stream a Claude Messages API response that includes thinking, that output comes through `thinking_delta` and `signature_delta` events. A handler that matches only `text_delta` picks up the content of `text` blocks and passes over the rest.

Add cases for both thinking event types. A streamed message can hold several kinds of content block, including `text`, `tool_use` and `thinking`, so it pays to switch on the type. If the stream breaks partway through a thinking block, that block cannot be partially recovered, and the most recent text block is where streaming can resume.